**Agent tokens**

Agent tokens are short-lived, signed tokens that a self-hosted Claude Managed Agents server can send along with an agent's MCP calls. The receiver of a call uses the token to verify which agent is calling. The feature is optional, and it is available only when you host the server yourself.